To save time, Jonas plans to run his contract-extraction prompt through Claude first, skim the output, and keep whatever looks fine as the correct answers for later tests.

That reverses the order an eval needs. An eval is a test that models take, and Claude Academy's Introduction to Evals course compares it to an exam whose teacher writes the answer key before anyone sits it. What Jonas should build is a labeled set: cases (inputs paired with expected answers) whose expected answers a person has written down. He reads each contract, writes the expected value for every field himself from the document, and finishes before any model runs. The code grader, the code that checks answers, then compares each model's output against what he wrote.